**The Python constructor takes `middleware=[first, second]`, so I figured `with_middleware()` wants a list as well. Right? Also, do the extras run ahead of the client's own?**

Neither guess holds in the Anthropic Python SDK. `with_middleware()` takes each added middleware as its own argument:

```python
client.with_middleware(first, second)
```

The method returns a copy of the client. In that copy, the middleware already registered on the client comes first and the added middleware comes last. Since each middleware wraps the next, the client's middleware wraps the additions. With a logging middleware on the client and a timing middleware added, the logger's "before" code runs first and its "after" code runs last. The copy shares the original's HTTP client, so don't close it.